**Plugins API options for taking a plugin away from members**

The Plugins API, available to Claude Enterprise organizations, has two options for taking a plugin away from members while you review it. One is reversible and applies to organization-owned plugins. The other is permanent. In a nightly security inventory, this step is used only if needed, and it comes after listing plugins, flagging them, and downloading the flagged versions.